**What are the data handling terms for workload authorization grants, and which endpoints do they cover?**

Workload authorization grants, a beta feature of Claude Managed Agents, are not eligible for zero data retention (ZDR) and not eligible for HIPAA. The ZDR status has one exception: self-hosted Managed Agents under Legacy ZDR are eligible. The HIPAA status applies to all Managed Agents sub-features, not only to this one.

Sessions are stateful resources, so a session's transcript persists until you delete it. These terms apply to three endpoints:

* `/v1/agents`
* `/v1/sessions`
* `/v1/environments`